**What to reply when a meeting event arrives**

Yuki, a junior developer at a career coaching firm, is writing the endpoint that receives Zoom's meeting notifications. She has two questions: what to answer when a message fails its authenticity check, and whether to update the database before saying everything is fine.

The Express `handleWebhook` skeleton in the Zoom plugin for Claude, part of the guide "Meeting + Webhooks + OAuth Refresh Orchestration", treats regular webhook events like this:

```ts
if (!verifyZoomSignature(req, secret)) {
  return res.status(401).send('invalid_signature');
}

await enqueue(req.body); // durable queue write
return res.status(200).send('ok');
```

`verifyZoomSignature` compares the request's signature header with one computed from the webhook secret. When it fails, the reply is HTTP 401 with `invalid_signature`, and nothing is queued. Otherwise the handler awaits `enqueue`, which writes the event body to a durable queue, and only then returns HTTP 200 with `ok`. Updating meeting state is the job of a separate component, `ProjectionWorker`.